A banker inherits a merger workbook that shows no error messages, yet one output refuses to move when she changes an assumption. She wants to know what most often causes faults that give no visible sign.

The audit-xls skill, in the earnings-reviewer plugin of Anthropic's anthropics/financial-services repository, names a prime suspect. It states that hardcoded overrides are the number one source of silent bugs in spreadsheet models, and so it tells Claude to search for them aggressively. A hardcode is a fixed value typed in where a formula or cell reference belongs.

Several of the skill's checks, run at every audit scope, look for them. One targets pasted-over formulas, where a cell looks like a formula but holds a hardcoded value. Another targets constants inside formulas, such as the `1.05` in `=A1*1.05`. A third looks at hidden rows and tabs, which could contain overrides.